**Per-tenant egress rules for Claude Agent SDK hosting**

Egress rules control outbound traffic at the proxy that an agent container's requests pass through. In a Claude Agent SDK deployment where several tenants share a container, apply these rules per tenant. Examples are distinct outbound IPs, distinct credentials, or distinct domain allowlists. The aim is that a compromised tenant cannot exfiltrate data by using the outbound policy that belongs to another tenant.